Lighthouse is Carta Healthcare's clinical data abstraction platform, which uses Claude to turn patient records into data ready for clinical registries. On this platform, prompting is the mechanism through which clinical expertise directly shapes how Claude reasons. An abstractor, the trained specialist who reads charts for registry data, may find that a specific registry data point isn't being extracted correctly. Her account of why then becomes a direct input to how Claude handles that field. That account covers the edge cases, the documentation patterns and what the prompt is missing.